**Q: I've run planning at a few companies, so I'm curious about the Code w/ Claude 2026 session "Claude & the self-driving company." My understanding is that it puts Claude in a role with actual say over planning, beyond just reading the records. Have I got that right?**

Yes. In the approach that the session describes, Claude guides product roadmaps, project planning and coordination, and it does so "with real authority," in the words of the session's description. The same description covers making company operations fully legible to Claude and keeping a single append-only log of unstructured activity such as coding sessions, Slack and calls.